**Where remote connectors work**

Remote connectors, Claude's web-based links to outside tools, work across all Claude surfaces. The list covers Claude on the web, Claude on mobile, Cowork, Claude Desktop and Claude Code. A remote connector needs no extra setup per surface: once it is connected, it is available everywhere. Desktop extensions differ here, since they are confined to Claude Desktop and Claude Code.